**The working folder for call prep**

The working folder is the single folder on the user's machine that Claude Cowork uses for a call prep task. The user drags in the files to be used, such as the mutual action plan, their own notes and the proposal, and then points Claude at the folder in Cowork's chat bar. Claude reads from this folder and writes the prep sheet back to it. An example path is `Accounts / Northwind / calls`.